**I had a project on an external disk that's now unplugged. What does `srt-win acl forget` do with its write grant, and what if the disk is gone for good?**

In Anthropic Sandbox Runtime on Windows (alpha), write grants are kept between sessions, and one on an unreachable volume (an unattached disk, a drive with no media, a locked BitLocker volume, a share that does not answer) cannot be taken off. The command still succeeds and lists that grant as pending. Once the volume is back, the next session start, `forget` or uninstall removes it, wherever the directory has been moved on that volume. For a volume that will not return, this command gives the record up and says what it leaves behind; nothing else drops one:

```bash
srt-win acl forget --drop-pending <path>
```